**Server setting or chart value?**

While applying changes for a self-hosted Claude Managed Agents upgrade, look at whether an item carries a Kubernetes mark. A marked item names a chart value, which must not be nested with the server's own settings. A server setting has one home per platform: Docker Compose users write it in `compose.config.yaml`, and Kubernetes users open the server values file and put it beneath `server.config`.